**`CLAUDE_AX_SCREEN_READER`**

`CLAUDE_AX_SCREEN_READER` switches Claude Code's screen reader mode on or off. A value of `1` renders screen-reader friendly output, meaning flat text with no decorative borders or animations. A value of `0` forces the mode off, even when the `axScreenReader` setting is `true`. If you pass the `--ax-screen-reader` flag, the flag takes precedence over the variable. Project and local settings cannot set it, because it is ignored there. It requires Claude Code v2.1.181 or later.

```bash
export CLAUDE_AX_SCREEN_READER="1"
claude
```